Posting text or images to Threads, replies included, is something a user can have Claude do through a connector. Text, link and image posts for LinkedIn Pages are supported too, along with image uploads there. The connector is Windsor.ai for Social Media, and its Claude marketplace listing states that each change needs the user's confirmation before running.